**What do most organizations actually use Inference hooks for? And can they screen files by Purview label without our server receiving the files?**

The most common deployment is data loss prevention (DLP). Inference hooks send a Claude Enterprise organization's governed prompts to an AI security server, an HTTPS service that the organization or its security vendor runs. For DLP, that server passes the transcript to a DLP scanner and denies prompts that carry regulated or classified material.

As for labels, yes. The server can allow or deny an uploaded file based on its Microsoft Purview sensitivity labels (MIP labels), and **Send file content**, the setting that sends the whole file, can stay off. This uses file checks, which are in beta and cover only some uploads on claude.ai.